To refer to a particular Claude Code subagent explicitly, you can use its agent ID, and there are two ways to get one. The first is asking Claude. The second is looking in `~/.claude/projects/{project}/{sessionId}/subagents/`, where Claude Code keeps the subagent transcripts. Every transcript there is saved under the name `agent-{agentId}.jsonl`.